The owner of a small online shop has built her storefront without a developer, and now her problem is running it and making it bigger. She wonders whether the tool she built it with plans to help after launch. Base44, the vibe-coding platform for full stack applications and websites, had that aim as of July 2026. According to Anthropic's customer story of July 15, 2026, the team wanted to turn Base44 from a tool that builds apps into one that also helps people manage and grow what they've built. Base44 Superagents, public by then, run workflows around those apps. The story tied the ambition to the models underneath, saying that the Base44 team's goals for the platform advance as Claude model capabilities do.